**The Claude in Chrome connector in Cowork**

Claude in Chrome, once installed and added as a connector in the Cowork workspace, gives Claude access to web dashboards. Claude opens the dashboard in a new browser tab and reads it directly. The metrics and context it finds there are pulled in alongside data from other connectors, such as Slack and Notion, so a briefing can draw on all of them.